Before letting drafted playbooks near a live alert, a QA-minded platform engineer asks for evidence that they would have diagnosed incidents they were not built from.

Phase 3 of Anthropic's On-Call Kit, Validate, supplies that test. The incidents held out during mining are replayed and graded, and the results go to `replay-results.md`.

In the kit's fictional web-shop example, the phase took about 30 minutes and replayed 8 held-out incidents, with the result 5 ✅ · 2 ⚠️ · 1 ❌ · 0 🚫 = 87% pass. The one ❌ was a decline spike misattributed to a coincidental deploy. That failure produced a proposed diff to the `card-declines.md` reference, adding a check of the upstream processor's status feed before any correlation with deploys. The diff was applied and the gate passed.